Once a remote session has been deleted, its transcript cannot be brought back through the Compliance API, and the session is no longer returned. The deletion itself never comes from a call to the local or remote session endpoints: for Claude Enterprise organizations, both families list sessions and retrieve transcripts but cannot delete anything, because the session endpoints are read-only.